**I don't have admin rights on my work Mac, and I'm pretty sure updating Claude Desktop always needs them. Am I stuck?**

Administrator rights aren't always required; it depends on the folder that holds the app. When Claude Desktop for macOS is installed in `~/Applications`, the Applications folder belonging to your own user account, you can update it without administrator privileges.

The requirement you have in mind applies to the system folder, `/Applications`. There, updating takes administrator access and write permissions to `/Applications`, `Claude.app` and all contained files. Separately, your organization may have disabled auto-updates via enterprise policies in order to manage updates centrally.